**The May 1, 2024 Revision of Anthropic's Consumer Terms of Service**

Anthropic reviews its policies and terms with the stated goal of giving users the highest level of protection and clarity. One revision, to the Consumer Terms of Service, took effect on May 1, 2024.

The subject of that revision was subscriptions bought inside an app. For people who had purchased a subscription to one of Anthropic's consumer services via an app, the updated terms gave clearer language on two points: how to pay for the subscription and how to manage it. Claude Pro was the example that Anthropic gave of such a consumer service. The condition is part of the change, because the clarification as Anthropic summarized it concerned subscriptions purchased via an app.

Anthropic's notice about the revision also carried two product announcements. The first was that Claude had become available as an iOS app, which people could get through the Apple App Store. The second was the Claude Team plan, which the notice called new at the time. Anthropic presented the Team plan as an offering for businesses that wanted to raise their productivity by collaborating with Claude.

*Review questions*

1. On what date did the changes to the Consumer Terms of Service take effect? They took effect on May 1, 2024.
2. Which purchases did the clarified payment and management language address? It addressed consumer subscriptions purchased via an app.
3. Which audience did the notice name for the Team plan? It named businesses seeking greater productivity.